**Claude Models on Google Cloud (Anthropic managed) in Claude Desktop**

Claude Models on Google Cloud (Anthropic managed) became an inference provider in the Admin Console with Claude Desktop v19.28495.1 (2026-12-15), alongside Claude Platform on AWS, for third-party (3P) deployments. The same release added Google sign-in for the Google Cloud provider. Once all computers have this version, an administrator sets it up in three steps:

1. Set `inferenceCredentialKind` to `interactive`.
2. Enter a desktop-app OAuth client in `inferenceVertexOAuthClientId` and `inferenceVertexOAuthClientSecret`.
3. List models in `inferenceModels`.